**I removed a service account's Google Cloud access, but the agent session it started is still going. Is that a bug?**

It's the expected behavior for Claude Managed Agents on Claude Models on Google Cloud (Anthropic managed). The access check happens at the moment a session or deployment is created. It isn't repeated while the session or deployment runs, so taking Google Cloud access away from the creating identity leaves a running session running.

You have to stop the session explicitly. Send it a `user.interrupt` event, and send no `user.message` event afterward. Wait for the status to become `idle`. At that point, archive or delete the session if you're done with it.